# Decision guide: where to manage Claude billing

Billing for Claude Pro, Max, and Ultra is handled in different places, depending on how the subscription was bought and what you want to look at.

**Did you subscribe through Claude for iOS or Claude for Android?** The Apple App Store or Google Play processes your payment. Your payment method and your receipts are managed in your app store account, and the store determines which payment options you can choose from.

**Did you subscribe on the web?** Use Settings > Billing in Claude. Credit cards and debit cards are the only accepted payment methods for web subscriptions. To edit your billing details, click your initials or name in the lower left corner, select "Settings", open Settings > Billing, and click "Update" next to your payment method. Fill in the payment update form with the new details and click "Update" again to save. The updated payment method is charged the next time the subscription renews.

**Are you looking for monthly API credits?** Max, Ultra, and Team plans have monthly API credits, and these are shown in the Claude Console. Open Settings > Billing in your linked Console organization, where all credits are listed with their amount and expiry date. Usage is never charged to your Claude plan.

| What you need | Where to go |
|---|---|
| Payment method or receipts, iOS subscription | Apple App Store account |
| Payment method or receipts, Android subscription | Google Play account |
| Billing details, web subscription | Settings > Billing in Claude |
| Monthly API credits (Max, Ultra, Team) | Settings > Billing in the linked Claude Console organization |